The outreach step of grow-pipeline, a skill in Anthropic's Small Business plugin, includes an owner review of the drafted message sequences. The owner reads message one in full, skims the shape of the rest, and then edits. Edits are expected. Every correction folds back into the voice profile, the shared record used to write in the owner's voice, so the same fix does not have to be made twice. If no mail connector is present, the whole step runs draft-only and the messages are formatted to paste anywhere.